Priya is building a note-taking bot for a tutoring company. She has heard that JWT is deprecated and wants to know which credentials her bot must carry to enter a Zoom call.

The bot authentication guide for the Zoom Meeting SDK, part of the Zoom plugin in Anthropic's knowledge-work-plugins repository, opens its timeline with this state: JWT signatures required, ZAK optional. A JWT signature is generated server-side from the SDK Client ID and Client Secret, and every join needs one. Only the JWT App Type was deprecated. A ZAK (Zoom Access Key) is a short-lived credential proving the bot is authenticated as a specific Zoom user, useful for authenticated-only meetings.

```javascript
await ZoomMtg.join({
  signature: signature,
  sdkKey: sdkKey,
  meetingNumber: meetingNumber,
  passWord: password,
  userName: "Meeting Bot",
  zak: zakToken,  // Optional
});
```

That starting state has an end date: from February 23, 2026, external meetings require a ZAK or an OBF (On-Behalf-Of) token.